**Self-test: four exercises on CMEK with the Admin API (Python SDK)**

These exercises cover customer-managed encryption keys (CMEK) on Claude Platform, and not Claude Enterprise, Claude Platform on AWS, or Claude Models on Google Cloud (Anthropic managed), which are set up differently. Assume `client = anthropic.Anthropic()`.

**1. A colleague registers an Azure Key Vault key with only `type`, `vault_uri`, and `key_name`. What is missing?**

The vault's tenant ID. The complete call is:

```python
external_key = client.organization.external_keys.create(
    display_name="<friendly-name>",
    geo="us",
    provider_config={
        "type": "azure",
        "vault_uri": "https://<your-vault-name>.vault.azure.net/",
        "key_name": "<your-key-name>",
        "tenant_id": "<your-tenant-id>",
    },
)
```

**2. How do you check the registered key, and how do you read the result?**

Call `client.organization.external_keys.validate("ekey_<id>")` with the external key ID. Success is an `external_key_validation` object whose `status` is `success` and whose `error` is `null`. A `status` of `failure` comes with an explanation in `error`.

**3. You can pick a long-used workspace or a fresh one. Which is better?**

The fresh one, provided that it retains data, which any CMEK workspace must do. Data already in an older workspace remains under Anthropic's key.

**4. Write the attach call. Can you roll it back?**

```python
workspace = client.organization.workspaces.update(
    "<workspace-id>", external_key_id="ekey_<id>"
)
```

Supply a workspace ID with the `wrkspc_` prefix, and read the attached key's ID from `workspace.external_key_id`. There is no rollback. Should the key later be deleted, the data it protects is beyond Anthropic's ability to recover.